**Collecting failed host checks in one place**

An operations manager at an e-commerce company asks developers to paste screenshots into a chat channel whenever a remote coding session shows a sandbox or policy warning. Many forget.

Claude Desktop can report these failures through its OpenTelemetry export. In SSH remote sessions, where Claude Code runs on the host, Claude Desktop checks the sandbox and, from version 3.6556.1, the policy. With `otlpEndpoint` set in Claude Desktop's configuration, the collector receives events for failed checks.

The events arrive under the `service.name` value `claude-desktop`, so that is the value to filter on. They are named `desktop_ssh_sandbox_check_failed` and `desktop_ssh_policy_check_failed`. One setting stops them: if `otlpDesktopLogLevel` is `off`, the collector doesn't receive these events. The manager should set `otlpEndpoint` and confirm that `otlpDesktopLogLevel` has another value.